**I'm new to this. Could I have Claude drive a desktop while a user sits and waits, and expect it to be faster than the user clicking through?**

Don't count on it. The computer use tool lets Claude operate a desktop through screenshots, mouse actions, and keyboard input, and latency is one of its known limitations. For interactions between a person and the AI, it might be too slow next to someone simply operating the computer themselves.

Pick work where speed isn't critical. Gathering information in the background is a good fit, and so is automated software testing, since nobody needs each click to land immediately. Run such tasks in trusted environments as well.